Someone reading a nonconformance report (NCR) who finds no line for a location tends to conclude that no parts are there, when possibly nobody looked. The claude-for-manufacturing plugin guards against that misreading in version 4 of its NCR contract, the shape handed from `ncr-writeup` to `root-cause-capa`. Every one of the five location types gets addressed, even at a zero quantity, and the entries are sorted by urgency, one per location. The list that holds those entries is named `containment`.